**How to set up Abo Fles in a project and check what its agents cost**

Abo Fles is a Claude marketplace plugin that chooses a model and an effort level for each subagent. Four of its slash commands, as its listing describes them, cover project setup, agent limits and spending.

1. **Add the project override.** Run `/init`. It writes an Abo Fles override block into the project's CLAUDE.md file, and the block comes with tier suggestions based on what the code does.

2. **Decide how many agents a task may start.** The `/agents` command is called the agent gate, and it can either show the current setting or change it. The choices are auto, which is sized by tier; a number N, which applies to this task; off; or ask again.

3. **Look at the session's cost.** Run `/bill` to see what this session's subagents cost. The output gives the unit index per model and side, where a side is an agent's role, such as Analyse, Verify or Approve. It also gives the real tokens and dollars, and it shows what Abo Fles saved versus running all of the subagents on one model.

4. **Go through the agents one at a time.** Run `/history` for one line per agent of this session. Each line carries time, side, status, confidence, model and effort, tokens, dollars and the amount saved. A totals line comes with them. The output is the pane's Agents card rendered as text.